Users do not always stay put while a Claude-powered support agent streams its answer. A person might ask about policy details, move elsewhere on the site, and come back expecting to read the reply. Displaying chunks of text as they arrive is only part of a streaming implementation, and that return visit needs its own provision. The chatbot should therefore include a mechanism that saves the full response.